Raising the timeout did nothing for a hotel group's developer: creating a session works, sending messages works, but the call that listens for the housekeeping agent's progress hangs without printing a character. The cause is the HTTP client. PHP's default buffered PSR-18 client never returns for the open-ended session event stream of Claude Managed Agents. In the PHP SDK, `streamStream()` needs a streaming Guzzle transporter, passed for that request through `requestOptions`:

```php
$streamingClient = new GuzzleHttp\Client(['stream' => true]);

$stream = $client->beta->sessions->events->streamStream(
    $session->id,
    requestOptions: ['transporter' => $streamingClient],
);
```

Only `streamStream()` calls take this override. Other calls, such as `$client->beta->sessions->events->send()`, keep the default client. Guzzle can be installed together with the SDK:

```bash
composer require "anthropic-ai/sdk" "guzzlehttp/guzzle"
```